**Q: How do I work out the URL for a server behind our Claude Enterprise MCP tunnel? Internally it's `http://docs-mcp.example.corp:8080`.**

Build the URL from three parts: the route name, the tunnel domain shown on the tunnel's page in claude.ai, and the server's path. The internal address belongs under `routes` in the proxy config, where a route name points to it. For a route named `docs`, the tunnel domain `abc123.tunnel.anthropic.com` and the path `/mcp`, the result is:

```text
https://docs.abc123.tunnel.anthropic.com/mcp
```

That URL goes into a custom connector, and each MCP server behind the tunnel needs one custom connector. If you are deploying another install of an existing tunnel, skip every server that already has a connector, because it doesn't need a new one.